Claude in Chrome can create a Salesforce contact for a meeting attendee who does not exist in the CRM yet and link the call activity to the new record in one step. A follow-up prompt might say: "Go ahead and create a contact for Alex at NewCo. His title is Director of Partnerships—you can pull the rest from his email signature in the calendar invite. Then log the activity against that new record." All paid plan users have access to the extension.